**Admin console instructions and MCP servers in terminal Claude Code**

The admin console's organization instructions and MCP (Model Context Protocol) servers reached Claude Code in a terminal with version 2.1.359, released January 5, 2027. The addition covered organizations with their own model provider that a terminal can use. The same version added a warning for the case where Claude Code can't see your Enterprise Admin Console sign-in, such as with a locked Keychain, and uses your own login or API key.